**Q: I'm building a proper Zoom MCP integration and want my dev setup to behave like production OAuth. Which redirect approach comes closest?**

According to the OAuth setup guide in the partner-built Zoom plugin (Anthropic's knowledge-work-plugins repository), the best match is an `ngrok` tunnel in front of a local callback server:

```text
Local app: http://localhost:3000/oauth/zoom/callback
Public redirect URL: https://your-subdomain.ngrok.app/oauth/zoom/callback
```

Your own app receives the callback directly, which mirrors the real flow and is useful if you also need to exchange the authorization code for tokens automatically. The costs are that you must run both the local server and the tunnel, and that you are exposing a local service to the internet. Because of that exposure, the guide says to keep the callback narrow and temporary.